**For analytics I want two things from each cited Claude reply: the plain answer as a string, and a count of the sourced claims. Where do those live?**

Both come from the `content` array of the Claude API Messages response. With citations enabled on a document, the answer is split across several `text` blocks. Concatenating their `text` values in order gives the readable answer. Blocks that state a claim backed by a document carry a `citations` list, while connecting pieces such as "According to the document, " or ". The custom document mentions " have no `citations` key. In Python, with the response's JSON body parsed into a dict named `body`:

```python
blocks = [b for b in body["content"] if b["type"] == "text"]
answer = "".join(b["text"] for b in blocks)
sourced_claims = sum(1 for b in blocks if b.get("citations"))
```

Using `.get` keeps the connecting blocks from raising an error.